**Readiness review before a Claude Enterprise domain claim**

Use this review before anyone begins deciding settings in a Claude Enterprise deployment. For each of the six prerequisites, write down its current status and the person at the company who owns getting it done.

| Prerequisite | Must-do? | Status | Who owns it |
|---|---|---|---|
| At least two members assigned the Owner role directly (and in the group mapped to Owner if identity provider role mappings are used) | Yes | | |
| Identity provider connected, single sign-on (SSO) enforced | Yes | | |
| Provisioning app set up in the identity provider | Yes | | |
| Domain verified and claiming on | Yes | | |
| Naming convention for Claude groups | No | | |
| Billing owner identified | No | | |

The review fails if any hard block is not yet in place or if any row has nobody responsible for it. Resolve those gaps before moving on to settings.

The domain row needs extra scrutiny, because claiming, which routes everyone signing in with a company address into the organization, cannot be undone once it is on. Ask these questions before approving it:

- Has the domain been verified?
- Is organization creation on the domain restricted?
- Is SSO actually enforced, rather than merely configured?
- Is JIT or SCIM provisioning live?
- Have employees with personal Claude accounts on the domain been told in advance?

A "no" to any of the first four means the technical conditions aren't met. A "no" to the last means people could find out about the change only after losing their old account.